**Q: I'm just getting started with subagents in Claude Code. Once Claude hands work to one of these helpers, is there any way to see which model actually did it?**

Yes. Open the task list:

```
/tasks
```

Claude Code 2.1.243 (August 25, 2026) added the model that each subagent ran on to `/tasks`, along with its effort level. A subagent is a helper agent that Claude delegates part of the work to. The same information was added to the agent detail dialogs, so you can check either place. Because the details are shown for each subagent, you can compare the model and effort level across several subagents. `claude --version` shows whether your install is 2.1.243 or later.